Rails Query, Lewis Buckley's plugin in the Claude marketplace, accepts queries in two forms: ActiveRecord or SQL. Beyond plain queries, its listed features are schema and model introspection (examining the structure of the database and the app's models), EXPLAIN, pagination of results, and remote execution via Kamal. The plugin is a read-only tool, works through `rails query`, and applies to Ruby on Rails 8.2+ apps.